Adding `task_budget` to `output_config` is only part of setting an advisory token budget for Claude's agentic loop. Because task budgets are in beta, a Messages API request to a supported model such as Claude Opus 5.6 must also opt in with a beta header. The required value is `task-budgets-2026-03-13`, and Python SDK code passes it as an argument to `client.beta.messages.stream`:

```python
betas=["task-budgets-2026-03-13"]
```